A genealogy helper lets Claude search birth records and then census records. Its developer wrote two fixed requests: the first carries the tool definitions, and the second carries only the messages and is always displayed as the final answer.

Two rules of a hand-written tool loop on the Claude API are missed here. First, the request that delivers `tool_result` blocks (the tools' outcomes) must send the same `tools` as the opening request. Second, the number of rounds is not fixed at one. After each response, the code checks `stop_reason`. While it equals `tool_use`, the code runs each requested tool, appends the response's `content` unchanged as an `assistant` message, adds a `user` message with one result per `tool_use` block, and sends again with those `tools`. Any other `stop_reason` value ends this cycle and is handled according to its own meaning.